Searching, document text, and file uploads appear in the names of five tools from a single Claude plugin. Both search tools end in `_public`: `search_documents_public` and `search_results_public`. The document tool is `get_full_document_text`, and the upload-related tools are `render_file_upload_widget` and `list_uploaded_files`. This group comes from the LinkSquares plugin for Claude, which its marketplace listing describes as letting users search contract data directly from Claude.